When Claude retrieves a webpage or PDF, the site's publisher may keep a record of the request, including the URL that was fetched and request metadata. What gets kept is set by each publisher's own policies. This holds for the Claude Platform web fetch tool even though the tool is eligible for Zero Data Retention, an eligibility that also carries restrictions for Covered Models.